# Questions and Answers: "Get Per-User Cost" in the Claude API

**Which Claude API operation shows cost for each user over a period of time?**
The operation is called "Get Per-User Cost", and it appears in Anthropic's Claude API reference under the heading User Cost Report. Its purpose is to retrieve per-user cost across a date range.

**What method and path does a request use?**
The method is GET, and the path is `/v1/organizations/analytics/user_cost_report`. Written as a request line:

```
GET /v1/organizations/analytics/user_cost_report
```

Read from left to right, the path starts at `/v1`, passes through `organizations` and `analytics`, and ends with the report's name, `user_cost_report`, written in lowercase with underscores.

**In what currency are the costs given?**
The User Cost Report states cost in USD.

**Is the figure for the whole organization or for individuals?**
Although the path sits under `organizations`, the report is described as per-user, so cost is given by user.

**Does the documentation flag the endpoint in any way?**
Yes. The reference marks it [Legacy], putting that tag ahead of its one-line description: "[Legacy] Get per-user cost in USD across a date range."

**Which part of the Claude API reference contains it?**
It belongs to the organization analytics group within the beta API documentation on platform.claude.com, at `/docs/en/api/beta/organization/analytics/user_cost_report`.